A user analyzing brand visibility in a Claude-authenticated session will not see Claude-sourced answer text in the results that come back. Prompt, source and finding records derived from those Claude answers are excluded as well, while the other supported AI answer engines stay available. This condition is part of how the AthenaHQ plugin in the Claude marketplace returns data.